A market-research tool uses one coordinating Claude agent and several small helpers that each fetch and summarize a page. All of them run with identical settings, so trivial helper jobs get the same treatment as the final analysis.

The effort parameter, set in the Messages API as `output_config.effort`, lets each role spend tokens differently. It has five levels: `low`, `medium`, `high`, `xhigh` and `max`, though not every model offers the top two.

As a general guide, `low` is the most efficient, with significant token savings and some loss of capability. It suits simpler jobs where speed and cost matter most, such as these subagents. `medium` saves a moderate amount and fits agentic tasks that balance speed, cost and performance. `high` uses as many tokens as excellent results require, for complex reasoning, difficult coding and agentic tasks. Where a model's own recommended levels differ, those take priority.